**Relinking interrupts billing through the connection**

Relinking a customer whose connection has a refresh token creates a billing gap in Linked billing, part of Claude Platform OAuth (beta). Billing through the connection stops from the unlink until your new code exchange succeeds. Before you begin, agree on a time with a person who has the Admin or Billing role in the customer's organization.